**Q: We sent around a slide of strong AI metrics and nobody reacted. What are we missing?**

A: Probably the story. Anthropic's Enterprise AI Transformation Guide says numbers alone rarely inspire action, and that both executives and employees need stories that bring data to life. It advises creating narratives around quantified results. The guide illustrates this with a hypothetical sales team that uses AI to cut proposal turnaround from 5 days to 2 hours. In that situation, it says, an organization should share the story behind the result instead of just reporting the metric.